A security manager at a publishing house is asked to set an upper limit on what a fact-checking agent may contact. She wants to write it down once and know that the operators cannot quietly widen it.

The `openshell-policy` quickstart in anthropics/claude-quickstarts, which governs Claude Managed Agents running in NVIDIA OpenShell sandboxes, calls this limit a ceiling. There is one file per kind of agent, stored under that agent's profile:

```
policy/profiles/<p>/ceiling.yaml
```

It states the most network access any of that agent's sessions may ever hold. A person writes the file and signs it. Nothing in the quickstart accepts a ceiling that is unsigned or that has changed since it was signed, so an edit by an operator would be refused. In OpenShell's own vocabulary, the same file is called a boundary policy.